List Tunnel Certificates in the Claude API can be called from a shell with curl. The command below reads the tunnel ID from `$TUNNEL_ID` and the API key from `$ANTHROPIC_API_KEY`, which it sends as a Bearer token in the `Authorization` header. The `anthropic-beta` header is required because the Tunnels API is in research preview, and the API may change without a deprecation period.

```bash
curl https://api.anthropic.com/v1/tunnels/$TUNNEL_ID/certificates \
    -H 'anthropic-version: 2026-10-21' \
    -H 'anthropic-beta: mcp-tunnels-2026-06-22' \
    -H "Authorization: Bearer $ANTHROPIC_API_KEY"
```